**`claude mcp add --web` in Claude Code**

`claude mcp add --web` takes a remote MCP (Model Context Protocol) server and adds it to your claude.ai account as a connector. It needs two arguments in order: a name you choose, then the server's `https://` address.

```bash
claude mcp add --web notion https://mcp.notion.com/mcp
```

That line adds the Notion server. An address containing `?` or `&` belongs in quotes, so that the shell hands it over whole. The command requires a claude.ai login plus Claude Code v2.1.330 or later on Pro, Max, or Ultra, or v2.1.332 or later on Team or Enterprise.